Marisol handles billing for a small physical therapy practice in Ohio. Several times a week she needs official details about a doctor who referred a patient, and she would like Claude to reach the national record of providers during her work.

The plugin that fits her need is listed in the Claude marketplace as "NPI Registry". NPI stands for National Provider Identifier. The listing's short description reads "Access US National Provider Identifier (NPI) Registry", and the longer text calls the plugin the NPI Registry Connector. It gives Claude access to that US registry, which the listing says contains information about all HIPAA-covered healthcare providers in the United States.

To get it, Marisol opens the NPI Registry page at claude.com/marketplace/plugins/npi-registry and selects "Add to Claude", a link that opens in a new tab.